An agent placed on a Claude Managed Agents (beta) roster is not thereby available to a workflow run, the background execution of a multi-agent program that the coordinating agent writes. Runs ignore `subagents.predefined_agents`. An existing agent becomes usable in a run by appearing in `workflows.predefined_agents`, and the workflow can also define agents of its own. Neither a roster nor an advisor is a prerequisite for this feature, called dynamic workflows, and having either one does not prevent an agent from starting runs.